**Q: We'd like each Jira issue to point to a web page outside Jira. What does the API call that, and how do I add one?**

The Jira Cloud REST API calls an external web link on an issue a remote link. According to the jira-api skill in Anthropic's claude-tag-plugins repository, `GET /rest/api/3/issue/{keyOrId}/remotelink` lists an issue's remote links, and `POST` to the same path adds one. The POST body wraps the details in an `object` with a URL, a title, a summary and an icon, in this shape:

```
{"object":{"url","title","summary","icon":{"url16x16"}}}
```

To read, update or delete a single remote link, use `GET`, `PUT` or `DELETE` on `/rest/api/3/issue/{keyOrId}/remotelink/{id}`.